**After a refusal on turn 3, I just keep appending new user messages to the history. Why does turn 8, on a different topic, also get declined?**

Turn 3 is still in the history that you send. As long as a Claude API conversation holds the declined turn, the same model keeps returning refusals on later turns. You have three ways out: delete the declined turn from the conversation, reword it, or, if you retried on another model and it answered, carry on the conversation with that model. The fix differs if you use message threads: there, start another thread.